Priya works on a security team and is building an inventory of the artifacts that employees created in Claude chats. For each one she wants to know what it is, when it was made and how big it is, but she has no use for the text itself at this stage.

The Claude API has a compliance endpoint for exactly this, called "Get artifact metadata". She sends a GET request with the version's ID in the path:

```
GET /v1/compliance/apps/artifacts/{artifact_version_id}
```

The endpoint describes a single artifact version per call and leaves out the content body. Priya's inventory script can therefore loop over the version IDs it holds, call the endpoint once for each, and record the descriptive fields without handling any artifact text.